**Q: Service account key saved in org settings: does the proxy get the actual key?**

No. For a Google Cloud service account key or a private key saved in your organization's settings (a bundle in Organization settings > Claude Tag), Claude Code's self-hosted Agent Proxy gets only a token made from the key. The key stays with Anthropic, and the provider sets the token's lifetime.

This differs from static secrets saved in the same settings. A bearer token, a password, or an AWS secret access key is also stored by Anthropic, but the secret itself goes to the proxy when a request needs it.